**A review that waits on itself**

Ingrid's team runs an automated code review built on the Claude Agent SDK. It checks style first, then looks for security holes, then examines test coverage. None of the three steps needs the others' output, yet developers wait for all of them end to end.

Subagents, the separate agent instances that a main agent spawns for focused subtasks, can run concurrently. Independent subtasks then finish in the time of the slowest one rather than the sum of all of them. If Ingrid's three checks took two, five and three minutes, running them in sequence would cost ten, while running them together would take about five.

She defines `style-checker`, `security-scanner` and `test-coverage` as three entries in the `agents` parameter of her `query()` options, so that they can run simultaneously instead of sequentially. The gain applies to subtasks that are independent of each other.